**One of our employees passed Okta login and then got "Account creation is blocked" in Claude. What does that mean?**

On an Enterprise plan or in a Console organization using SCIM provisioning, this is a symptom of an Okta SSO/SCIM email mismatch. Single sign-on (SSO) authentication succeeded, but Claude found no provisioned account matching the email that SSO sent.

What the person experiences depends on one setting. If your organization restricts organization creation, which is recommended, the person is blocked entirely and sees "Account creation is blocked". If organization creation is not restricted, the person bypasses your organization and creates or lands on a free personal Claude account instead of their provisioned seat. Both outcomes come from the same mismatch between the SCIM email and the SSO email.